`remember for this channel` is the phrase used in Claude Tag to save a correction to memory. It fits cases where Claude missed a pattern that the team follows, including the way the team checks work. The correction is held in the channel's notes, so everyone in the channel benefits from it going forward. Those notes apply to every thread in that channel.